**Keep the ordinary tools when adding a wrapper tool**

The ordinary tools stay in the request when a developer adds a wrapper for bundling calls on the Claude API. In a Claude Cookbook recipe dated March 5, 2025, the definitions for `get_weather` and `get_time` (Python dictionaries called `weather_tool` and `time_tool`) were still sent to `client.messages.create` in the Anthropic Python SDK, with one more definition placed after them:

```python
tool_choice={"type": "auto"},
tools=[weather_tool, time_tool, batch_tool],
```

That third entry, which wraps invocations of the first two, is the batch tool.